A host's own URL is the required audience for a Google Cloud ID token from Claude Code's self-hosted Agent Proxy when no audiences are listed. If a service expects a different audience, name it for that host in the proxy's secrets file, and tokens for the host are then confined to the audiences you named. The place for this per-host list is the `audiences` field of the entry that sets `identity: gcp_id_token`.